**Adding business context to a CRM sales report in Claude.ai**

Additional context is information a user gives Claude in Claude.ai beyond what the connected CRM (customer relationship management system) records. An uploaded file such as a Q4 sales goals document is a typical example. When Claude builds a sales report from HubSpot data, this extra material lets it produce an analysis that is more tailored to the particular business.